A game studio reaches Claude through Google Cloud (Anthropic managed), and Lucía, its DevOps lead, wants to see the organization's key configs from her laptop. She already works with the `gcloud` command-line tool and is unsure which address and credential the request takes.

On Google Cloud (Anthropic managed), the List External Keys call goes to `claude.googleapis.com`. The URL names her project, the `global` location and `claudeOrganization/invoke`, followed by the endpoint's path, `/v1/organizations/external_keys`. The bearer token is a gcloud access token:

```bash
curl https://claude.googleapis.com/v1/projects/$ANTHROPIC_GOOGLE_CLOUD_PROJECT/locations/global/claudeOrganization/invoke/v1/organizations/external_keys \
    -H 'anthropic-version: 2026-10-21' \
    -H "Authorization: Bearer $(gcloud auth application-default print-access-token)"
```

Lucía sets `ANTHROPIC_GOOGLE_CLOUD_PROJECT` to her project before running it. The shell executes `gcloud auth application-default print-access-token` and places its output in the `Authorization` header, so she does not paste a token by hand.